**Systems Built for a Screen and Systems Built for Agents: A Comparison**

Anthropic's guide "The AI investment firm" contrasts how an investment firm's systems were built with how they are being opened up and designed now. The people making the change are the engineering and data teams. The guide says that these teams work with Claude more than any other, that other teams' agents depend on the systems they build, and that besides writing code with Claude they rebuild the firm's systems and data so that agents can use them as well.

| Kind of system | Who it was or is built for | What the guide describes |
|---|---|---|
| Most existing systems of record | A person looking at a screen | Data teams now make them available to agents as tools |
| Legacy systems being modernized | Not specified | Claude first maps the system and extracts the business rules buried in its code |
| New systems | People and agents | Designed so that an agent can work with them as easily as a person can |

The guide names six things that data teams offer to agents as tools: tick stores, the security master, positions, the deal pipeline, portfolio-company metrics, and data warehouses. Claude is connected to these systems through the Model Context Protocol (MCP).

Access is limited in two ways. It is set by team and business unit, and each agent gets only the access that its task needs.

The guide gives a reason for starting legacy work with a map: agents work best on systems they can read.